**Deciding where a fix to generated behavior belongs**

When generated code in the Anthropic SDK for TypeScript misbehaves, the repair belongs upstream, in the generator or the OpenAPI spec. The repository's CLAUDE.md accepts that a local patch may need to land first, in which case the pull request has to state that the real fix is upstream. The symptom points to the owner. Faults in serialization, SSE decoding, retries or request building are classed as a generator bug. An actual response that doesn't fit the generated types, through a nullability mismatch, unknown enum member or missing field, is classed as a spec bug.